**Deciding the fate of a thinking block that fails the check**

Claude Fable 5.1 thinking blocks are checked on replay to confirm that the content before them, such as `system`, `tools`, and earlier messages, is unchanged. A developer can choose between two outcomes for a failing block, rejection or dropping. The choice was described on September 1, 2026, requires the beta header `thinking-binding-controls-2026-08-01`, and is made by setting `prefix_mismatch_behavior`.